**Q: Which tools does the PR Review Toolkit's `review-pr` command declare, and how do my arguments get into it?**

Five tools are listed as allowed: `Bash`, `Glob`, `Grep`, `Read` and `Task`. They appear in the frontmatter, the metadata block at the top of `plugins/pr-review-toolkit/commands/review-pr.md` in anthropics/claude-plugins-official, together with the description and the argument hint:

```
---
description: "Comprehensive PR review using specialized agents"
argument-hint: "[review-aspects]"
allowed-tools: ["Bash", "Glob", "Grep", "Read", "Task"]
---
```

The arguments are optional review aspects, meaning the areas of code quality that you want checked, such as `tests` or `errors`. They reach the command through the `$ARGUMENTS` placeholder in its body:

```
**Review Aspects (optional):** "$ARGUMENTS"
```